**Q: Which payments does tax-season-organizer pull for 1099 prep, and what happens if QuickBooks doesn't show who got paid?**

For year-end 1099 prep, this skill in Anthropic's small-business plugin tells Claude to query each connected system for all payments made to individuals or businesses for services in the tax year. Payments for goods, refunds and internal transfers are left out. For the ledger, meaning the business's accounting system, Claude tries the live connector first and falls back to a CSV export. QuickBooks may return only category-level totals with no breakdown by payee. When that happens, the user needs to export a Transaction List by Vendor so that the payments can be tied to the people and businesses who received them.